**Q: Daylight Security and Claude: what does it do?**

Daylight Security monitors Claude usage in an organization for security investigations and compliance purposes. It is one of the integrations built on the Claude Compliance API, which lets teams monitor Claude activity within security tools they already use. The API is available to Claude Enterprise plans and Claude Platform customers, with different data for each. Claude Enterprise exposes conversation content, session content, and activity feed events. Claude Platform exposes activity feed events but not prompts or model responses. On Claude Enterprise, the Primary Owner enables the API, you create an access key, and then you connect with the Daylight Security setup guide.